Self-service deflection rate is a success criterion that looks upstream of a ticket router, including one built on Claude. It gives the percentage of potential tickets that self-service options resolve before they enter the routing system. A higher rate indicates effective pre-routing triage. The target range is 20–30 percent, and top performers achieve 40 percent or higher. The metric can be useful whether or not an LLM handles the routing.